**Q: Does OpenTelemetry interact with zero data retention the same way for Messages API calls and Claude Managed Agents?**

No, the two cases differ. For Messages API requests, zero data retention and Full content tracing work together. Full content is the mode that includes prompts and responses in spans, and the Claude API holds that exported content only in memory until it has delivered it to your destination. From there, your observability platform stores it under its own access and retention settings.

Claude Managed Agents isn't eligible for zero data retention in the first place. Turning on OpenTelemetry doesn't alter that product's data retention, which stays the same as before.